**An Agent Proxy log that shows nothing for a test session**

The log of Claude Code's self-hosted Agent Proxy can stay empty for a test session when sessions connect directly. Check the runner's Claude Code version and any `claude` that a wrapper script or lifecycle hook starts. A `claude` that doesn't support the Agent Proxy can cause the direct connection, and so can a wrapper that doesn't pass the runner's environment through. Update each `claude`, have each wrapper pass the runner's environment through, and apply the runner egress rule.